**Our homegrown cluster has a basic network plugin that ignores NetworkPolicy. Will Anthropic's sandbox chart still work?**

That cluster doesn't meet the requirements. The `cma-sandboxes` Helm chart for self-hosted Claude Managed Agents (beta) runs on GKE, Amazon EKS, and other Kubernetes clusters, but a network plugin that enforces NetworkPolicy has to be in place first.

The cluster also needs:
- The Agent Sandbox controller from `kubernetes-sigs/agent-sandbox` (on GKE, the Agent Sandbox add-on)
- Nodes that run gVisor

Your own namespace needs:
- Restricted Pod Security Standard labels
- A Secret holding the environment ID and the environment key
- The dispatcher's TLS certificate

Set up all of these before installing the chart.